Taking the advisor model away from an older-style agent in Claude Managed Agents (beta) means editing a list. There, the advisor sits among the entries of `agents` in the `multiagent` block. The client resends the block with its type unchanged and that one entry gone. Where nothing else was in the list, sending `"multiagent": null` does the job. This procedure applies to agents still on the `coordinator` type, which predates `multiagent_20261001`.